Replies in a command-line database assistant appear as they are generated. Its Python developer wants to learn why the long schema prompt misses the cache, without giving up streaming.

Cache diagnostics on the Claude API, which reports where consecutive requests diverged, works with streaming. The full `diagnostics` field arrives on the `message_start` event, and the Python SDK exposes it on the final message:

```python
client = anthropic.Anthropic()
SYSTEM = "You explain this schema. <document>...</document>"
question = {"role": "user", "content": "List the tables."}

r1 = client.beta.messages.create(
    model="claude-opus-5-6",
    max_tokens=1024,
    cache_control={"type": "ephemeral"},
    system=SYSTEM,
    messages=[question],
    diagnostics={"previous_message_id": None},
)

with client.beta.messages.stream(
    model="claude-opus-5-6",
    max_tokens=1024,
    cache_control={"type": "ephemeral"},
    system=SYSTEM,
    messages=[
        question,
        {"role": "assistant", "content": r1.content},
        {"role": "user", "content": "Describe the orders table."},
    ],
    diagnostics={"previous_message_id": r1.id},
) as stream:
    for text in stream.text_stream:
        print(text, end="", flush=True)
    r2 = stream.get_final_message()

diagnostics = r2.diagnostics
```

`None` here means no divergence was detected, and a `cache_miss_reason` of `None` means the comparison is pending. Otherwise `diagnostics.cache_miss_reason.type` gives the reason.